**Q: I'm new to beta features in the Claude API. Which headers go on a curl request that updates data controls for a Google-managed project?**

The beta endpoint Update Google-Managed Project Data Controls takes an `anthropic-beta` header, which is an array of beta names, and an optional `anthropic-version` header. Anthropic's example request sends these values along with a bearer credential:

```bash
curl https://api.anthropic.com/v1/organizations/providers/google/projects/$PROJECT_NUMBER/data_controls \
    -H 'Content-Type: application/json' \
    -H 'anthropic-version: 2026-10-21' \
    -H 'anthropic-beta: google-managed-data-controls-2026-09-01' \
    -H "Authorization: Bearer $ANTHROPIC_API_KEY" \
    -d '{}'
```

Replace the empty body with `cmek` (encryption key control), `storage` (storage bucket control), or both. The credential in `Authorization` must identify a user or a service account, since an Admin API key gets a `403` error.